`vaultIDs` and `authorization_token` are the two spots where GitHub credentials enter a Claude Managed Agents (beta) session. `vaultIDs` attaches a vault, the store that holds the credential for the GitHub MCP server. `authorization_token` is a key on the `github_repository` session resource and accompanies the mounted repository. Both appear among the arguments of `$client->beta->sessions->create` in the Anthropic PHP SDK:

```php
vaultIDs: [$vault->id],
resources: [
    [
        'type' => 'github_repository',
        'url' => 'https://github.com/org/repo',
        'mount_path' => '/workspace/repo',
        'authorization_token' => 'ghp_your_github_token',
    ],
],
```